`AnalyticsSkillChatCoworkUnifiedMetrics` is an object in the Claude organization Analytics API that records a skill's use in Chat and Cowork unified on one day. It divides that use into two parts. The `chat` part holds the skill's use in chat conversations, and the `sessions` part holds the skill's use in Cowork sessions.